A developer who needs the name and payload of a web event for command channels, live streams, far end camera control, subsessions or whiteboards can look it up, along with other event groups, in one events reference for the Zoom Video SDK for Web. Listeners for these events follow the pattern `client.on('event-name', handler)`, for example:

```typescript
client.on('live-stream-status', (status: LiveStreamStatus) => {});
```

The document sits in the video-sdk skill of the Zoom plugin, which is partner-built for Claude and published in the knowledge-work-plugins repository that Anthropic keeps on GitHub.